**Q: I assumed Claude Tag runs on my laptop through the Slack app, so my machine does the work. Right?**

No, your local machine isn't where the work happens. Claude Tag, which is Claude working in your team's Slack channels, runs each task in an ephemeral cloud sandbox, a temporary environment in the cloud. When Claude reads a dozen threads or cross-checks a plan, that activity takes place in the sandbox built for the thread. Once it finishes, Claude posts the result into the Slack conversation. Because the answer lands in the channel thread, everyone in that channel can read it, put it to use, and build further work on top of it.